Finding out which versions a skill has on the Claude platform takes a GET request to the path that ends in `versions`, with the skill's identifier substituted for `{skill_id}` and no individual version named:

```
GET /v1/skills/{skill_id}/versions
```

This call is part of the Skills API, which is in beta, and the API reference gives it the name List Skill Versions.